An AnnData object whose `adata.X` looks normalized may still carry the integer counts that scvi-tools needs. One route to them is `adata = adata.raw.to_adata()`, which applies when `adata.raw` is present. The other is a `counts` entry in `adata.layers`, which is used by naming that layer in the later `setup_anndata` call. Both routes are described in the data preparation reference of the scvi-tools skill in Anthropic's Bio-Research plugin.